**Summarizing commits and issues every morning without a checkout**

A daily summary of repository activity needs no local copy of the code if Claude can read through the GitHub API. Allowing `mcp__github__list_commits` and `mcp__github__list_issues`, two GitHub MCP tools, provides that access. Set a `schedule` trigger with `cron: "0 9 * * *"` for 09:00 UTC, and grant `contents: read`, `issues: read` and `id-token: write`. The job's only step is then the Claude Code GitHub Action, here with the model `claude-opus-5-5`.

```yaml
- uses: anthropics/claude-code-action@v1
  with:
    anthropic_api_key: ${{ secrets.ANTHROPIC_API_KEY }}
    prompt: "Generate a summary of yesterday's commits and open issues in ${{ github.repository }}"
    claude_args: |
      --model claude-opus-5-5
      --allowedTools "mcp__github__list_commits,mcp__github__list_issues"
```